A backend developer at a logistics company runs a Model Context Protocol (MCP) server whose jobs take a long time, and her clients keep asking the server whether anything has changed. She wants to know who in the MCP community is responsible for both problems, so that she can follow the work instead of guessing at its direction.

Both problems belong to the MCP Tasks and Events Working Group, a Working Group with two missions. The first is to continue developing Tasks, MCP's existing foundation for durable asynchronous execution, which matches her long jobs. The second is to define how servers proactively notify clients of state changes, which matches her repeated checking. To follow along, she can look up the group's weekly Working Session at meet.modelcontextprotocol.io and read the `modelcontextprotocol/ext-tasks` and `modelcontextprotocol/ext-events` repositories.